# Choosing `url` or inline `content` for Claude for M365 bootstrap skills

When the Claude Office add-ins run through Bedrock, Vertex AI, Foundry or an LLM gateway, each entry of a bootstrap endpoint's `skills` array carries its file inline in `content` or points to it with `url`, optionally with `sha256`, the file's hash.

| Entry | Treated as changed when | Downloaded on a reload of the array |
| - | - | - |
| `url` with `sha256` | `sha256`, `name` or `description` differs; a new `url` alone is ignored | Unless the hash matches the one from the pane's last load of that skill |
| `url`, no `sha256` | Always, since the add-in can't tell | Every time |
| Inline `content`, no `sha256` | `content`, `name` or `description` differs | Never |

A change to an entry makes the add-in load the array again. So does an added, removed or reordered entry, or one that failed last time. Beyond the limit of 200 skills, only a different number of entries matters. The download column also governs scheduled bootstrap calls, and only skills within the 200 are fetched. A pane that has just loaded holds no copies and downloads each of those skills' `url`.

**For a large skill, pick `url`.** Inline content is part of the bootstrap response and uses up the call's 10 seconds. URLs are fetched afterward, and only for skills that the add-in keeps.

**With `url`, add `sha256`.** One entry without it counts as changed at every check.

**Consider inline `content` only for small skills.** It needs no separate download, at the price of a bigger response.

Two costs are the same either way. The add-in keeps every loaded skill in memory, so files should be small. It also sends each kept skill's name and description to the model on every request, so a long `description` raises request size and cost.